The agent ID returned by `client.beta.agents.create` (Anthropic TypeScript SDK) is the handle for reusing a Claude Managed Agents agent. Agents are persistent, reusable and versioned, so an application creates one once, stores the ID and supplies it to each later `sessions.create`. In production, `agents.create` is part of setup and stays out of the request path.

```typescript
// storedAgentId was saved during setup
const session = await client.beta.sessions.create({
  agent: storedAgentId,
  environment_id: environment.id,
  async_tools: { type: "enabled" },
});
```